The audit log export email in Claude Enterprise goes to the Owner who requested the export. It contains a download link for the aggregated logs, and the link is active for 24 hours. The message may not arrive right after the Owner clicks "Export logs", because there can be a delay between triggering the export and receiving the email while the logs are being aggregated.